`TEST_API_BASE_URL` is a setting for the test suite of the anthropics/anthropic-sdk-java repository, which holds the Anthropic SDK for Java. Most of that suite's tests run against a mock server generated from the OpenAPI spec. When `TEST_API_BASE_URL` is set, the tests run against something other than that mock server.